Someone whose unread messages are spread across Slack, Microsoft Teams and Gmail can have Claude Cowork gather them into one topic-grouped list, with a reply already drafted wherever an answer is needed. The list covers Slack DMs and mentions, the Teams activity feed and the Gmail inbox. Claude Academy teaches this workflow, at about 10 minutes, under the title "Slack and Teams message sweep".